Writes and secret reads are among the calls that sessions can make, by default, once a certain kind of entry exists in the secrets file of the self-hosted Agent Proxy for Claude Code. On the hosts listed in that entry, sessions get whatever permissions stand behind it. For that reason, the AWS or Google Cloud limits on roles, compute, secrets and blocks have to be in place first, and the entry is added afterwards. The entry in question is one that uses the proxy's own AWS or Google Cloud identity.